An operator copies a tunnel token out of the Claude Console, registers a certificate authority (CA) there, and has that CA sign a server certificate. Both static credentials then go to the tunnel stack, the components running in the private network. For MCP tunnels on Claude Platform, a research preview, this hands-on path is manual authentication, the second choice beside the recommended programmatic access.